Partway through a Claude turn, an application might want to raise `max_tokens`, switch `stream` on, or supply fresh authorization tokens in `mcp_servers`. All three edits are permitted when the turn is continued with a resumption token. The same goes for `service_tier`, `thread`, `server_timeout_minutes` and the `thinking.block_binding` setting. `cache_control` can vary as well, although its top-level value stays fixed on a thread continue request. Together with the token and the appended blocks, these make up the list of changeable fields for a resuming request under the Resumable Messages beta.